Instead of listing which shelves are running low, a hardware store's stock assistant should file the reorder itself. The store's inventory vendor has given the developer the URL of its remote MCP server, and she wonders where that address goes and where the agent gets signed in. Both happen in the MCP servers field of the Claude Console's builder for Claude Managed Agents, which is in beta on every model. The field accepts remote MCP servers, each one added by URL. It is also the place to authenticate the agent so that it can take action on her behalf. A separate Tools field extends the agent with MCP tools and a pre-built agent toolset. After configuring, she can start a test session in Console's inline session runner and watch the event stream to check the behavior.